# Hooks in the Claude Agent SDK for TypeScript: what several releases added

A hook is code that runs at a named event in a session. Some hooks return event-specific values in an object called `hookSpecificOutput`. Releases between 0.2.121 and 0.3.152 of the Claude Agent SDK for TypeScript extended hooks at four points.

At the start of a session, `SessionStart` hooks gained two abilities in 0.3.152. Returning `reloadSkills: true` triggers a re-scan of Skills, and `hookSpecificOutput.sessionTitle` sets the session's title.

After a tool runs, a `PostToolUse` hook can replace what the tool returned. Version 0.2.121 added `updatedToolOutput` to the type `PostToolUseHookSpecificOutput`, and the field works on all tools. The same release deprecated `updatedMCPToolOutput`, so new code should use the general field.

When assistant text is shown, the `MessageDisplay` event applies. It arrived in 0.3.152 and lets a hook either transform the text of an assistant message or hide it as it is displayed. It acts on a different target from `updatedToolOutput`: `MessageDisplay` concerns assistant message text, while `updatedToolOutput` concerns the output of a tool.

For failures, `StopFailure` hooks received a more specific error value in 0.3.144. If the selected model does not exist or is not available, the hook sees `error: 'model_not_found'`, where earlier versions gave the generic `'invalid_request'`. Assistant messages changed in the same way in that release, so a host can detect the condition from either place.